**Q: I've been hardcoding a table of which Claude models support effort levels and fast mode for my settings screen. Can the Claude Agent SDK for TypeScript tell me this instead?**

Yes, the model info carries capability fields. Version 0.2.49 of the Claude Agent SDK for TypeScript added `supportsEffort`, `supportedEffortLevels` and `supportsAdaptiveThinking` so that consumers can discover model capabilities. Version 0.2.69 added `supportsFastMode` to `ModelInfo`, indicating whether a model supports fast mode.

Those fields describe what a model supports. To see the values resolved at runtime, read the `applied` section of `getSettings()`, which version 0.2.72 added. It contains the runtime-resolved `model` and `effort` values.